An AI trial in a regulatory writing group has just ended, and the team lead plans to send leadership one slide of results and move on. Anthropic's "Enterprise AI Transformation Guide for Life Sciences" advises a pilot post-mortem, a review after the pilot concludes, that looks past headline numbers. It should gather the moments when users found unexpected value, the friction that emerged in practice, and the workarounds teams invented when the tool didn't quite fit their workflow. The guide says these anecdotes are often more informative than the metrics. On the technical side, she should probe system reliability, integration snags, data-quality surprises and infrastructure needs that appeared only under real conditions. She should also ask why some teams embraced the tool while others quietly resisted, and what practical barriers got in the way.